"Do I have to get everything right?" asks Hana, a junior QA engineer whose team lead suggested that she finish a course on building with AI. She is at the end of AI Fluency for Builders on Claude Academy and is nervous that a single wrong answer will sink her result.

A perfect result is not required. The final quiz of AI Fluency for Builders is passed with a score of 80% or higher, so 80% itself counts as a pass. Hana should aim for at least that mark across the quiz's 8 questions. Once she reaches it, her completion badge for the course is added to her account, where she can view it and share a verifiable link.